An event planner needs to get several kinds of material to wedding guests over WhatsApp: a written note, a photo of the venue, a map pin, a PDF schedule and the caterer's phone details. Plain text alone will not cover it. The LetsBot connector for Claude, which links Claude to the LetsBot WhatsApp Business management platform, has a separate sending tool for each message type. Text goes through `send_text_message`. Media and documents use `send_image`, `send_video`, `send_audio` and `send_file`. A place is shared with `send_location` and a person's details with `send_contact_card`. Three more tools cover structured formats: `send_template`, `send_buttons` and `send_list`. For the planner's list, the matching tools are `send_text_message`, `send_image`, `send_location`, `send_file` and `send_contact_card`.